**An agent sandbox's share of the OAuth tokens**

An agent sandbox that works for one Linked billing customer gets exactly one of the OAuth tokens: the access token of the customer it serves. The refresh token stays out, and so do the tokens of all other customers. Your back end performs each refresh and sends the new access token in. Read section 4.1(b) of the Linked Billing Beta Terms before building this, and take any question about it to your Anthropic account team. Linked billing is part of Claude Platform OAuth, a Beta Service.